**`agent.tools` and `agent.skills` in a Create Session response**

`agent.tools` and `agent.skills` list the tools and skills of the agent in a session returned by Create Session (`POST /v1/sessions`, Claude Managed Agents beta). In the documented response, `agent.tools` holds the Managed Agents toolset:

```json
{
  "configs": [],
  "default_config": {
    "enabled": true,
    "permission_policy": {
      "type": "always_ask"
    }
  },
  "type": "agent_toolset_20260401"
}
```

Each entry in `agent.skills` has `skill_id`, `version` and `type`. The type is `"anthropic"` for an Anthropic-managed skill such as `xlsx`, or `"custom"` for a user-created skill with a `skill_` ID.